The `/chronology` skill of Anthropic's litigation-legal plugin (repository anthropics/claude-for-legal) builds timelines from uploaded files and from declared document sources, meaning the storage locations listed in the plugin's configuration. It has an instruction for the case where one of those declared sources can't be accessed. Claude is told to name the unreachable source explicitly in the Gaps section of the chronology output, rather than silently proceeding as though nothing were missing.